**How `/config` manages `minimumVersion`**

`minimumVersion`, the Claude Code setting that stops updates from installing a version below the one it names, doesn't always have to be typed by hand. Claude Code writes it when you switch update channels in `/config` and choose to stay on your current version. Moving from `"latest"` to `"stable"` is the switch that asks whether to allow a downgrade or stay. Claude Code clears the key when you return to `"latest"` in `/config`.